**I'm new to this and just got through the warmup in Anthropic's agent-sdk-workshop. What can I build next?**

After `00-warmup`, the workshop gives you five main breakouts to choose from:

- `chief-of-staff`
- `customer-support`
- `sre-agent`
- `account-intelligence`
- `freeform`

The workshop asks you to pick one. The warmup kept you on the familiar company-briefing agent so you could learn the breakout style of configuration, in which you pick tool categories, pick sub-agents and edit the system prompt directly. A good check before moving on is whether you can see that the guided demo's `build_options()` and the breakouts' `_build_options()` follow one pattern and build the same `ClaudeAgentOptions` shape.